When a Model Context Protocol server serves a skill at `skill://git-workflow/SKILL.md`, that skill has to be named `git-workflow`, since the last segment of the skill path and the name must match. The server also cannot advertise metadata that differs from what the `SKILL.md` header actually says. Both are MUST-level constraints that the Skills Extension (SEP-2640, Final, created 2026-04-23) places on an entry's `uri`, its `frontmatter.name` value and its `frontmatter` object.